`hosts` is a field of the Claude Tag Activity Feed events `ccr_agent_proxy_rule_created` and `ccr_agent_proxy_rule_updated`. It holds the domain entry's hosts as they are after the change. If the organization uses a customer-managed encryption key, or couldn't be checked for one, `hosts` is empty whatever the change was. These events come from changes in claude.ai or through the Claude Tag API, a beta API offered to Claude Enterprise organizations only.